Prompt caching, Anthropic's feature for caching frequently used context between API calls, suits detailed instruction sets: extensive lists of instructions, procedures and examples shared with Claude to shape its responses. Anthropic notes that developers often put only a few examples in a prompt. With prompt caching, it says, they can get even better performance by including dozens of diverse examples of high-quality outputs.